A customer of a dental scheduling app writes in again, asking why nobody has answered. Fatima, new to the support team, is puzzled: she saw a polished reply from Claude in the escalation's thread that morning and assumed it had gone out.

It had not. Claude Tag can write a customer reply, but it does not send it. When Claude triages an escalations channel, each draft waits in the escalation's thread until an agent reviews it and sends it from the team's support tool.

Fatima's steps are short. She opens the escalation's thread, reads Claude's draft, opens any earlier ticket that Claude matched to it, and sends the reply from the support tool herself. A draft visible in the thread means the first response is written and still needs a person to deliver it.